# Connector traffic and credentials in Claude Desktop on Claude for Government

A connector gives Claude tools that call an outside service. Claude Desktop on Claude for Government has a built-in Microsoft 365 connector, and administrators can add further connectors on the Config page. The sandbox is the local virtual machine where the shell commands and code that Claude runs in Chat and Cowork execute. Connector calls do not originate there. The desktop application makes them, outside the sandbox, and both kinds of connector reach their endpoints directly from the user's device. Where a system proxy is configured, the calls pass through it.

Credentials come in three forms:

- **OAuth tokens.** The tokens for the Microsoft 365 connector and for administrator-added connectors are kept on each user's device, encrypted by the operating system. Mac uses macOS Keychain, and Windows uses DPAPI.
- **Bearer headers.** When an administrator enters a bearer header on the Config page for a connector they add, that header is delivered to each user's desktop.
- **Sign-ins to plugin-declared servers.** A plugin can declare a server that the user signs in to. That sign-in is stored in a different way from connector OAuth tokens, and on Windows and Linux it is not encrypted.

Artifacts can also invoke connector tools, and they are held to the tool settings that apply when Claude calls a connector directly. If an administrator has switched a tool off, a call from an artifact is refused. If a tool requires approval on every use, an artifact cannot run it until the user approves that particular call.